Paying more or less per token does not buy a different context window among these Claude models: each has 1M tokens of context and 128K tokens of synchronous max output. Base prices per million tokens, input then output, vary widely. From $0.10 / $0.50 is the starting price of Claude Haiku 5.5. The $2 / $10 rate is Claude Sonnet 5.6. The $4 / $20 rate is the legacy Claude Opus 5.5, and the $8 / $40 rate is Claude Fable 5.2.